A streamed Claude API response includes several kinds of events, and most of them are markers that say a message or a content block has started or ended. A developer who wants to put Claude's words on screen needs the events that hold the generated text itself, one chunk at a time. Those are the ContentBlockDelta events.